`BetaClaudeCodeManagedSettingsModeParam` is the parameter type for the Claude Code managed settings mode in the beta Claude API. It is one of two objects, and each carries a `type` field with its own value. `BetaClaudeCodeManagedSettingsOrganizationModeParam` has `type: "organization"`, while `BetaClaudeCodeManagedSettingsRBACGroupsModeParam` has `type: "rbac_groups"`. The definition reads:

```
BetaClaudeCodeManagedSettingsModeParam = BetaClaudeCodeManagedSettingsOrganizationModeParam or BetaClaudeCodeManagedSettingsRBACGroupsModeParam
```